Sibusiso develops on Ubuntu and has been copying file paths out of Claude Code's output and pasting them into his file browser by hand. On his WSL machine he tried clicking a path, and nothing happened.

Claude Code's fullscreen rendering, a research preview, opens URLs and file paths with a modifier click: hold `Ctrl` on Linux and Windows, or `Cmd` on macOS, and click. When Claude Code itself handles the click, a file path in tool output opens in the file manager with that file selected.

Linux and WSL add a requirement that may explain his silent click. A file manager must provide the `org.freedesktop.FileManager1` D-Bus interface, and without one, clicking a file path opens nothing. He should check that such a file manager is present, and that he is holding `Ctrl`.